**Q: Claude Code couldn't read saved credentials for one of my MCP servers. What category of problem is that?**

It is an authentication error. Claude Code groups its credential messages for MCP (Model Context Protocol) servers under authentication, including these three:

```
MCP server "<name>" requires re-authorization (token expired)
Couldn't read the stored credentials for MCP server "<name>", so the request didn't run
A request to MCP server "<name>" was sent without your stored credentials
```

The wording tells you what happened. In the first, the server's token expired and it needs re-authorization. In the second, the stored credentials were unreadable and the request never ran. In the third, the request did go out, but it lacked your stored credentials. `<name>` identifies the server in each message.